Claude Docs received an export update that Anthropic announced on December 2, 2026. From that date, people with whom a doc is shared in Claude Docs can export most shared docs, whatever access level they were given. The change extends to people outside the organization of the person who shared the doc. It applies to most shared docs rather than to every one of them.